**Self-test for on-call staff: timing a CA switch on a Claude Enterprise MCP tunnel**

These questions cover MCP tunnels on Helm and Docker Compose, including research preview tunnels on release 3.0.0 or later. CA stands for certificate authority.

**1. An install ran well for months. After a setup run, an Owner sees one more CA under Certificates. What does that tell you, and where do you work?**
The install's stored CA was lost. You switch to the CA that setup added, using OpenSSL 3, in the cluster for Helm or on the first host for Docker Compose.

**2. On Docker Compose, the stored certificate verified as `OK`. What shows that the proxy has loaded it?**
The line `TLS certificate reloaded` in the output of this command, rerun from the deployment directory until it appears:

```bash
docker compose logs --since 1h mcp-proxy
```

Its time has to fall after the setup run. If no such line arrives within 2 minutes, create the proxy and tunnel client containers again.

**3. The first host is serving the new certificate and the fingerprint matches. Two added hosts are untouched. Can the tool call test start?**
Not yet. Copy the new certificate to both hosts, and test when each has the new server certificate.

**4. What is the Helm counterpart of that wait?**
After the Owner confirms the fingerprint match, hold the tool call test until no old pod is left.

**5. When is the old CA revoked, and how is it identified?**
In the last step, after the tool call test passes. Follow "Revoke an unused certificate": list the CAs that the tunnel's installs use, and the old CA is the one missing from that list. Revoking a CA makes requests fail immediately on any install that still uses it.